An intern at a sports-highlights startup types a model name from memory into a report filter, gets a successful but empty result, and tells the team that nobody uses that model. The name had a typo.

The Usage and Cost Analytics API (beta) doesn't reject bad filter values. A misspelled entry in `models[]`, an unknown API key ID or an unknown workspace ID matches nothing, with no error. Under the legacy Usage and Cost API, an unknown API key or workspace ID did return an error, so habits formed there offer no protection.

A quick check is to drop the filter and send `group_by[]=model`, which shows the exact names that have usage in the range. The List API Keys and List Workspaces endpoints, or the Claude Console, give valid IDs. Each filter list takes up to 100 values.